The Smartling plugin in the Claude marketplace is aimed at localization managers, project managers and engineers who already work in Smartling. Its listing describes them as people who want fast answers or bulk actions without leaving their AI assistant. Four example tasks are given: checking a job's status, triaging quality issues, pulling a report and getting an instant translation.